Stripping an `org_` prefix from the organization identifier in a settings response is pointless, since none is there. That prefixed form belongs to the `organization_id` on chat, project, and Activity Feed records in Anthropic's Compliance API. The settings response carries a bare UUID such as `91012d09-e48b-438e-a489-1bebfd8fa6f9`, identical to `uuid` in the List organizations result. Get effective organization settings returns it in the top-level `organization_id` field.